**What "The cloud environments service returned an empty response" means in Claude Code**

*Question:* I ran `/remote-env` and was told the cloud environments service returned an empty response, yet the status was HTTP 200. Isn't 200 a success?

*Answer:* Claude Code got an answer it couldn't read. It requests your cloud environments list at several points, such as when you create a cloud session from the CLI or run `/remote-env`. An unreadable answer produces a message beginning one of three ways:

```text
The cloud environments service returned an empty response (HTTP 200 with no body).
The cloud environments service returned a response in an unexpected format (HTTP 200 with a non-JSON body).
The cloud environments service returned a response in an unexpected format (HTTP 200 without a usable environments list).
```

The condition is usually temporary. Before v2.1.236, Claude Code showed a raw JavaScript TypeError instead.